**Q: In the research-desk workshop, the code that actually runs the analysts goes inside the `dispatch_analysts` tool definition, right?**

No. In this Claude Managed Agents workshop from Anthropic's cwc-workshops repository, the definition holds no implementation at all. The stub `TODO(workshop-4)` in `src/lib/provision.ts` declares the custom tool for the head of research, the agent you chat with, and it has three parts: a name (`dispatch_analysts`), a description that tells the head when to use the tool, and a JSON schema with `tickers` and an optional `focus`. The work is done by the web app's own server, which becomes the tool's implementation later, in Act 5 of the workshop.